**Question: With the copilot-kit-ag-ui demo built and started, a made-up URL path returns 404 instead of the app. That's expected, right? No fallback to index.html?**

Right, that is expected. The server in the copilot-kit-ag-ui demo (Anthropic's claude-quickstarts repository, under `managed-agents/`) answers `GET /` with the built `web/dist/index.html`. It has no SPA catch-all, the kind of route that single-page apps use to return the index page for any unmatched path, so a path that the server doesn't know gets a 404. The demo's Claude Code skill `verify` lists this among its wiring probes: with the server started on port 8799, `GET :8799/` should come back with the built page.